**Decision guide: `default_config` or `configs` in a Claude Managed Agents toolset?**

Claude Managed Agents (beta, requested with `anthropic-beta: managed-agents-2026-04-01`) offers a built-in set of tools that an agent receives through a `tools` entry of type `agent_toolset_20260401`. That entry has two places for settings, and the choice between them depends on how many tools a setting should reach.

| What you want | Where it goes | JSON |
|---|---|---|
| A baseline for the toolset's tools | `default_config` | `{ "enabled": true }` |
| A permission policy for the toolset | `default_config` | `"permission_policy": { "type": "auto" }` |
| One tool that differs from the baseline | `configs` | `{ "name": "bash", "enabled": false }` |

**Pick `default_config` for the general rule.** It is a single object holding the defaults, such as `"default_config": { "enabled": true, "permission_policy": { "type": "auto" } }`.

**Pick `configs` for the exception.** It is an array, and every object in it points at one tool through `name` and overrides the default for that tool. The names `bash`, `web_fetch` and `web_search` all work here, and each one's `enabled` field switches it on or off independently of the others.

**Decide on the web tools by the job.** Set `enabled` to true on `web_fetch` or `web_search` only if the job as described needs the web. A general-purpose or open-ended job leaves both off.

**Plan for pauses before choosing `auto`.** With that policy, a tool call may stop and wait for your approval. If the run is unattended, the reply is `deny`. Never answer `allow` to every paused call.

An entry for a research job that needs search but not fetching:

```json
{
  "type": "agent_toolset_20260401",
  "default_config": { "enabled": true, "permission_policy": { "type": "auto" } },
  "configs": [
    { "name": "web_fetch", "enabled": false },
    { "name": "web_search", "enabled": true }
  ]
}
```